Fourteen tools with the `platform_core_` prefix and seven with the `platform_workflows_` prefix add up to 21, and no listed tool uses a third prefix. One name from the larger group is `platform_core_list_indices`, while `platform_workflows_get_connectors` belongs to the smaller one. This is the tool list that the Claude marketplace shows for the Elastic Cloud Serverless plugin.